# Timeline: selected changes in Claude Code 2.1.143, 2.1.144 and 2.1.145

**2.1.143**

Plugin dependencies became enforced. When an enabled plugin depends on another, `claude plugin disable` refuses to disable the one depended upon and shows a copy-pasteable disable-chain hint. In the other direction, `claude plugin enable` force-enables transitive dependencies. The `/plugin` marketplace browse pane started to display projected context cost as per-turn and per-invocation token estimates.

On Windows, Bedrock, Vertex and Foundry users got the PowerShell tool by default, with `CLAUDE_CODE_USE_POWERSHELL_TOOL=0` as the opt-out. The tool also began to pass `-ExecutionPolicy Bypass`, which a user declines by setting `CLAUDE_CODE_POWERSHELL_RESPECT_EXECUTION_POLICY=1`.

**2.1.144**

The browse and discover panes of `/plugin` added the time a plugin was last updated. CLI copy adopted "usage credits" in place of "extra usage", and `/usage-credits` became the new name of `/extra-usage`, although the old command name kept working.

**2.1.145**

Plugin previews grew again: before installing, a user can see a plugin's commands, agents, skills, hooks and MCP/LSP servers on the Discover and Browse screens.

The `claude agents` command gained a `--json` option that outputs live Claude sessions as JSON for scripting, with tmux-resurrect, status bars and session pickers given as examples. Its terminal tab title began to show the awaiting-input count, which signals from an alt-tabbed window that an agent needs attention.

The Read tool stopped giving a hard error when a whole-file read goes over the token limit. It returns the first page, truncated, together with a "PARTIAL view" notice.